**I typed `/model Sonnet 5` in Claude Code and got a "not found" message. Does the space matter? And a friend's version of the error has a "Try ... instead" bit that mine lacks.**

The space matters. With `/model <name>`, a name that can't be a model ID at all, such as one containing spaces, gets the same `Model '...' not found` message as a name that Claude Code couldn't confirm exists.

The `Try '...' instead` suggestion depends on the provider. On providers that use provider-specific model IDs, the message may add it, and it names that provider's ID for a fallback model. To see valid choices for your account, run `/model` with no argument.